The Anthropic Terraform provider, which manages an Anthropic organization and Claude Managed Agents resources as code, is documented in two places. Its full documentation is at platform.claude.com/docs/en/cli-sdks-libraries/sdks/terraform. The Terraform Registry, at registry.terraform.io/providers/anthropics/anthropic/latest/docs, has a reference page for every resource and data source that the provider offers.